Every department at a logistics company wants its own AI experiment, and the head of engineering cannot staff a separate project for each. He is looking for a company that solved this with shared tooling. Coinbase created CB-GPT, short for Coinbase GPT, an internal platform for building AI-powered applications for rapid experimentation and development. Anthropic's case study on Coinbase says CB-GPT allows teams to quickly prototype and launch new AI use cases, which supports the company's vision of providing AI assistance for all employees and customers. Varsha Mahadevan, Senior Engineering Manager at Coinbase, reported the output this way: "We've built over 35 to 50 applications."